`anthropic::Error` is the type that the narrower errors of the Anthropic SDK for Rust all convert into. A function does not return it by default. It returns the narrowest error that it can fail with, without variants that it cannot return:

- `CallError` if it sends a request
- `StreamError` or `BodyError` if it reads a response
- `ParseJsonError` if it only parses

The rule is stated in the `CLAUDE.md` of the anthropic-sdk-rust repository.